**I finished the self-hosted sandboxes quickstart for Claude Managed Agents. What do I have to decide before deploying workers for real?**

You have two decisions to make in this beta feature. The first is how the worker picks up work: it can be always-on, polling the queue continuously, or webhook-triggered, starting only when an event arrives. The second is where each session executes: in process, inside the worker that claimed it, or in a separate sandbox launched for every session.

The quickstart already made both choices for you. It runs a single `ant` CLI worker that polls nonstop and handles all sessions within one process, which is the always-on, in-process combination. Treat that setup as one option and review both decisions for your deployment.